Before a Claude Managed Agents (beta) session can mount `data.csv`, that file has to be uploaded and given an ID. In Python, passing its path to the Files API does both jobs:

```python
file = client.files.upload(file=Path("data.csv"))
```

The object that comes back holds the ID as `file.id`, which goes into the `file_id` field of the mount. Amazon Bedrock sessions are different, since they obtain files without the Files API.